Hundreds of spec sheets sit on a telescope retailer's shared drive, and they change whenever a manufacturer updates a model. The developer building the shop's Claude support chatbot wonders how it will tell a customer which eyepieces fit a particular tube, since none of those sheets reach Claude today.

Anthropic's customer support agent guide flags this dependency in its car insurance example. Providing product information, such as details of electric vehicle coverage, requires that Claude have the necessary information in its context. That requirement might imply that a RAG integration is necessary. RAG stands for retrieval-augmented generation: relevant material is retrieved and supplied to the model.

The wording is "might," so RAG is a possibility to assess, while having the facts in context is the firm requirement. For the retailer, the step is to decide how spec sheet content gets into Claude's context, with RAG as a candidate.